Calling `client.beta.dreams.create()` from the Python SDK launches a dream, the Claude Managed Agents job (research preview on the Claude API) that rebuilds an agent's memory store using past session transcripts. Its `inputs` list holds two typed entries, one with `"type": "memory_store"` and one with `"type": "sessions"`. A `model` is passed as well, and an `instructions` string is optional.

```python
dream = client.beta.dreams.create(
    inputs=[
        {"type": "memory_store", "memory_store_id": store_id},
        {"type": "sessions", "session_ids": [session_a, session_b]},
    ],
    model="claude-opus-5-6",
    instructions="Focus on coding-style preferences; ignore one-off debugging notes.",
)
print(dream.id)  # drm_01...
```